**Calling List Events with curl on the Claude API**

List Events, part of the Claude Managed Agents beta API, returns the events of a session. From a shell, the call needs the session ID in the URL and carries three headers: the API version, the Managed Agents beta flag, and the API key.

```bash
curl https://api.anthropic.com/v1/sessions/$SESSION_ID/events \
    -H 'anthropic-version: 2026-10-21' \
    -H 'anthropic-beta: managed-agents-2026-04-01' \
    -H "Authorization: Bearer $ANTHROPIC_API_KEY"
```

`$SESSION_ID` holds the session's ID and `$ANTHROPIC_API_KEY` holds the key. The request has no body.